An administrator who finds Access Transparency switched on for one workspace, or for the organization as a whole, may be seeing the result of a recently attached encryption key. Attaching a key can enable it at either level. The key involved is one the organization created in its own cloud for Anthropic to encrypt certain stored Claude data, under the feature called customer-managed encryption keys (CMEK).